**Browser toolset safety checklist**

The browser toolset (beta, Python and TypeScript SDKs) calls for six steps before its driver, the code operating the browser, runs against anything but a throwaway browser:

1. Write a URL policy refusing every `navigate` URL the task doesn't need.
2. Intercept requests in the driver and check them with the same rules.
3. Put egress policy on the container, so the network blocks what the driver can't see.
4. Confine uploads and downloads, or leave uploads off.
5. Gate consequential members (toolset methods such as `left_click` are members) with `confirm`.
6. Isolate the browser host in a dedicated container or VM per session.